**Sales reps waiting before a call**

Minutes before a meeting, a sales rep presses "brief me" and a Claude API agent starts researching the prospect's company. Too often the call begins while the agent is still digging.

When wall-clock time matters, one available lever is to tell Claude that time matters and show it how much time has elapsed. In Anthropic's published runs, doing so made tasks finish sooner and cost less per task, at a small cost in score.

The clock goes in as a new message appended after the newest user message, as a mid-conversation system message where the model accepts one. It is never delivered by rewriting `system`.

Since some score is given up, this counts as a tradeoff, and the published results are directional. The developer should run the briefing eval with and without the clock, then compare time, cost per task and brief quality before shipping it.